After a search of past quality records turns up nothing similar to today's cracked housing, a shift supervisor is ready to call it a fluke and move on.

Claude for Manufacturing's `inspection-to-capa` skill does not support that conclusion. Step 3 of the chain searches history for the same problem, automatically, at the moment the nonconformance report is written. When no prior history exists, the skill tells Claude to say so. Its reason is that "absence of recurrence is not evidence of a one-off."

The write-up the supervisor receives would state that no prior history was found, without presenting that as proof the crack was isolated. The chain continues on the usual terms: a quality owner confirms the report and its containment plan at Gate 1 before step 4 begins.